However a script came to exist, running it could send the user's email address as a client's identity, so Claude Code's privacy mod reads the scripts that a shell line names. It spots them without parsing, by matching words that are relative names with a script's extension or extensionless names written as `./name`. The search goes one level deep and ignores fields like `description`, covering just the line that runs. The number of scripts taken from one line is limited by `MOST_SCRIPTS`.